**Q: What do I log per review when I take the Claude Cookbook "Content policy enforcement with Claude" pipeline to production?**

Record six things for every review: the content, the fields Claude extracted, the ruleset version, the context (state or channel, for example), the verdict, and the trace showing how the rules evaluated. Keep rulesets immutable too: a change becomes a new version instead of an edit in place.

That record serves two purposes. When an auditor asks "why?" months later, you can show which ruleset version and which field values produced the decision. And before adopting a proposed ruleset, you can replay your history against it to see which verdicts it would produce.